**The `editorMode` setting in Claude Code**

`editorMode` controls whether the Claude Code prompt input uses Vim-style editing. Set it to `"vim"` in `~/.claude/settings.json` to enable that mode:

```json
{
  "editorMode": "vim"
}
```

The same option is reachable through `/config` → Editor mode. To turn Vim-style editing off, set Editor mode back to `normal`.